Sending Azure setup work to colleagues takes more than pasting commands: the directory (tenant) ID has to travel with them, and each command has its own runner. A subscription owner handles the second command that Anthropic's Verification Portal shows for linking the subscription. The first needs someone who holds a suitable Microsoft Entra role, with Cloud Application Administrator as one example.